The `files.store.*` location settings tell a self-hosted Claude Managed Agents server where its Files API storage lives, and each applies only to its own `files.store.backend` value. For `azure`, `files.store.azure.account` names the storage account and `files.store.azure.container` the container in it. For `gcs`, `files.store.gcs.bucket` names the bucket. For `s3`, the settings are `files.store.s3.bucket` and `files.store.s3.region`. For `directory`, `files.store.directory.path` points to an existing directory. Only `files.store.s3.region` (`CMA_FILES__STORE__S3__REGION`) has a default, the value of `AWS_REGION`, and it is required unless that variable is set.